**Settings > Usage for Claude usage credits**

Settings > Usage is the page where subscribers to a paid Claude plan (Pro, Max, or Ultra) keep track of usage credits, the pay-as-you-go balance that covers work beyond a plan's included limits. Its usage dashboard displays consumption in real time, reports month-to-date spending on usage credits, and keeps a usage history for reviewing past consumption patterns. The dashboard clearly distinguishes the plan's included usage limits from any usage credit consumption, so the two can be tracked separately.